Hiking routes are the output of a Claude-powered trail planner, saved as GPS track files. The developer wants each route drawn on screen while he reviews eval cases, but the report offers only a download chip.

The prebuilt full viewer in the `/claude-api hillclimb` workflow displays attachments of kind `image`, `svg`, `html`, `pdf`, `json` and `text`. Everything else falls under `file` and is offered for download. Showing a type the viewer doesn't cover means extending the viewer:

1. Edit the `ArtifactView` component in `report/frontend/atoms.jsx`.
2. Rebuild by running `frontend/scripts/build.sh`.

One obstacle comes first: the frontend sources are not extracted with the claude-api skill, so those files won't be among the skill's extracted contents. The change also affects only the full viewer, because the lite report renders no artifacts and simply links trace files.